Opening a PDF, an image, a Jupyter notebook or a text file on the local filesystem is something an agent in Claude Managed Agents can do with one prebuilt tool. All four kinds of file are handled by `read`, which is among the eight built-in tools of `agent_toolset_20260401`.